**Q: I've always doubled the backslashes in my saved commands for Code sessions on Windows. After a Claude Desktop update in December 2026, some of my paths behave differently. Did something change?**

Yes, the handling of backslashes changed. Claude Desktop v18.57950.2 (2026-12-09) changed Bash commands in Code on Windows to keep double backslashes as written, so a `\\` in a command stays `\\`.

Go through anything that you wrote with the old habit. Check your saved commands, and check your skills too, wherever they doubled backslashes in Bash commands. The change was reported for Windows only.